**If a model has no Bedrock inference profile under my preferred prefix, what does Claude Code actually send?**

Provided Claude Code can list the inference profiles in your Amazon Bedrock account, it resolves each model in this order:

1. The profile with your preferred prefix, which comes from your AWS region or from `ANTHROPIC_BEDROCK_REGION_PREFIX`.
2. Any matching profile, when the model has no profile with that prefix.
3. The built-in model ID with your preferred prefix, when the model has no matching profile at all.

So in your case it takes another matching profile if one exists. At step 3, Claude Code applies the ID without checking availability, although the startup model checks still cover the session's default models.